Before an Android app asks to join or start a Zoom meeting, it obtains access to the Zoom Meeting SDK by authenticating, and it does so once the SDK has been initialized. Two kinds of route are given for this: non-login/API user paths, or a signed flow. The step is called "Auth for SDK access" and is third in the core sequence of the Android Lifecycle Workflow, a guide in the Zoom plugin for Claude, which is partner-built and published in the GitHub repository anthropics/knowledge-work-plugins.